**What can an Agent Skill actually do at runtime, and does Claude need to read a script's code in order to use it?**

Skills run in a code execution environment that provides three things: filesystem access, bash commands and code execution. With those, Claude can run a utility script through bash without loading the script's full contents into its context. The only tokens consumed are for the script's output.

Take this command from a PDF form Skill:

```bash
python scripts/validate_boxes.py fields.json
```

The script checks for overlapping bounding boxes and returns "OK" or lists the conflicts. When Claude executes it, that result is what uses tokens, and the Python code inside `validate_boxes.py` doesn't have to enter the context.